**Q: Requests through our Claude Enterprise MCP tunnel began failing months after we added a second Docker Compose host, and nobody changed anything. Could it be the certificate?**

Check the certificate expiry date on the added host. When the setup component issues the server certificate, renewal happens about every 60 days and only on the first host. The added host holds a copy of `data/tls.crt` and `data/tls.key`, and requests fail when that copy expires.

To fix it, copy both files from the first host, set owner `65532` and mode `0600`, delete any transfer copy, and create both containers again. Repeat this after every renewal, and set an alert on each host's certificate expiry date.

If you issue the server certificate yourself instead, renew it on each host.